The `ant` CLI sign-in produces an access token that can manage admins in a Claude Console organization, provided the person who signed in is an admin. Managing admins through the Admin API means inviting an admin, giving a member the admin role, or changing or removing an admin, and only some credentials may do it. One more condition applies when IP allowlisting is on: the token has to be used from an address on the list.